# Troubleshooting Claude Code self-hosted runners by symptom

Self-hosted environments, in public beta on Team and Enterprise plans, run Claude Code cloud sessions on runners that you deploy in your own network. These entries match a symptom or message to its fix.

**Sessions start slowly even though you supplied a pre-warmed clone.** A pre-warmed clone is a copy of the repository that you provide so the runner can skip the initial clone. Start the runner with `--log-level debug`, start a session on that repository, and look for one of two lines:

- `Prefetched repo found at` followed by a path: the runner is using your clone. If startup is still slow, check whether the clone is shallow.
- `No prefetched repo, fresh init at` followed by a path: nothing usable was at that path. Confirm that the clone is located there, that the runner's user owns it, and that it has a remote named `origin`.

**A test runner can't register after an update.** Claude Code v2.1.347 checks company root certificates more strictly. Get the certificate reissued and replace the old copy.

**Requests fail with "Claude Code does not support this model".** The server rejects requests for a model that needs a newer Claude Code version than the one the session runs, and the error names the minimum version. The 5.6 models, for example, need v2.1.354 or later. Check model support before you pin a version, whether you pin it in the image or install a specific version on a bare host with auto-updates disabled.

**The runner logs `Claude Code started without` after the auto mode update.** Follow the advice in that message. The update ends with restarting the runner while it's idle and confirming that server-side auto mode checks are on. That test doesn't reveal connection settings that were never copied from repositories to the runner, so verify those separately.